**Q: I'm brand new to Claude Managed Agents and working in Java. I've made an agent, an environment and a vault. Could someone show the whole call that starts a session with one GitHub repo in it?**

This is the complete pattern in the Anthropic Java SDK, where Managed Agents lives under `client.beta()`:

```java
var session = client.beta().sessions().create(SessionCreateParams.builder()
    .agent(agent.id())
    .environmentId(environment.id())
    .asyncTools(BetaManagedAgentsSessionAsyncToolsEnabledParams.builder().build())
    .addVaultId(vault.id())
    .addResource(BetaManagedAgentsGitHubRepositoryResourceParams.builder()
        .url("https://github.com/org/repo")
        .mountPath("/workspace/repo")
        .authorizationToken("ghp_your_github_token")
        .build())
    .build());
```

`.agent(...)` and `.environmentId(...)` refer to your existing objects by ID. `.addVaultId(...)` attaches the vault, a credential store that here holds the GitHub MCP credential. `.addResource(...)` mounts the repository as a session resource at `/workspace/repo`, with its own GitHub token. Swap in your repository URL and a real token for the placeholders.